Permissions must come from somewhere when a role on Claude Platform on AWS carries the Zero Data Retention (ZDR) lockdown policy. That policy only denies batch creation and file upload on a workspace, so an Allow policy has to sit beside it. Two choices fit. A team can write a custom policy that grants synchronous inference on a single workspace, or it can attach the AWS managed policy named `AnthropicInferenceAccess`.